**Local execution, remote decisions**

A shell command can run on your server while the decision about what to do next is made at Anthropic. For the model to make that decision it must receive results, so the inputs and outputs of every tool call travel between your infrastructure and Claude Managed Agents (beta). Skills and memory stores follow a similar split: Anthropic is where they are stored, and your sandbox gets a copy for the session. The component that fetches those copies after claiming a work item, runs the requested calls and posts the results is the environment worker of a self-hosted sandbox.